**Q: I saw something called Save to Spotify in the Claude plugin marketplace. Is it just an uploader for audio files I've already recorded?**

No, its listing on claude.com describes something broader than uploading. Save to Spotify is a plugin that creates the audio episodes itself. According to the listing, it produces polished episodes with narration generated by text-to-speech (TTS), meaning the spoken audio is synthesized from written text, along with rich timelines and cover images. Once an episode is made, the plugin saves it to Spotify using the `save-to-spotify` CLI, a command-line tool. Its job therefore runs from building a narrated episode with artwork to delivering that episode to Spotify.